**Q: How does Zapier's marketing team use Claude Cowork for its homepage?**

As described in Anthropic's guide "Deploying Claude across your organization," Zapier's product marketing team uses Claude Cowork to prototype new homepage messaging before involving design or engineering. The team gives Claude the existing homepage as a baseline and loads a custom skill that encodes its voice, positioning intent and page-structure conventions. It then points Claude at the new direction and asks for a revised concept. Claude navigates to the live page, identifies the core modules and generates an HTML mockup aligned to the new positioning. The person operating it stays in a review loop, giving directional edits while Claude Cowork regenerates, and works on other things in parallel.